Suppose a claude.ai project's `cost_code` changes from `CC-4410` to `CC-2075`. Usage from before the change stays under `CC-4410`, and later usage counts toward `CC-2075`, where it is summed with any other project carrying that code in a report grouped by `cost_code`. This is how Claude Enterprise project tags, a beta feature, attribute usage: by the value in place at the moment of use, with one total per value.